**How has Snowflake's product leadership described the Anthropic partnership?**

Christian Kleinerman, EVP of Product at Snowflake, described it in Anthropic's Snowflake case study. He said the partnership "represents a massive leap forward in expanding on our promise to provide thousands of global customers with easy, efficient, and trusted AI for a holistic set of enterprise use cases." He went on: "By bringing Anthropic's industry-leading models to customers' enterprise data where it already lives, within the security and governance boundaries of the AI Data Cloud, we will unleash new ways for businesses to harness this data."